**An example role from List RBAC Roles**

List RBAC Roles (`GET /v1/organizations/rbac_roles`) in the Claude API, available to Claude Enterprise organizations only, returns each role as an object in the `data` array. The example below is a built-in role named "Project Editor", with its ID, its fixed `type` of `"rbac_role"`, and creation and update timestamps.

```json
{
  "id": "rbac_role_016J8xVtKpDq3Wy9ZmN2hR4s",
  "created_at": "2024-10-30T23:58:27.427722Z",
  "display_name": "Project Editor",
  "source": {
    "type": "built_in"
  },
  "type": "rbac_role",
  "updated_at": "2024-10-30T23:58:27.427722Z"
}
```